`k12-lesson-differentiation`, a Claude for Teachers skill for adapting existing lessons, includes detection for two curricula: Illustrative Mathematics and OpenSciEd. It treats a curriculum as confirmed in either of two cases. The teacher may name it explicitly, or the lesson that the teacher uploads may reference it, in which case the upload counts as implicit confirmation. After confirmation, Claude is to use that curriculum's discourse language and structures in the teacher plan, following the subject's reference file.